The operations engineer at a live-sports commentary site calculates per-token prices from the organization's Claude API reports and sees something odd. Some rows show plenty of tokens consumed but no token cost at all, and they drag the averaged price down.

He should look at the service tier of those rows. In the Usage and Cost Analytics API, token cost reads zero for rows whose `service_tier` is `priority`. Dividing that zero by a real token count gives a rate of zero, and leaving those tokens in a blended total understates the rate.

The fix is to group both `GET /v1/organizations/analytics/cost` and `GET /v1/organizations/analytics/usage` with `group_by[]=model` and `group_by[]=service_tier`, so that `priority` traffic appears in its own rows, and then to drop those rows before dividing. Effective rates come only from the remaining rows, each cost amount in cents over its matching token count.